A product manager asks how many users signed up last month. Finance counts paying companies, the growth team counts individual logins, and the two numbers disagree.

The data-context-extractor skill in Anthropic's data plugin (repository anthropics/knowledge-work-plugins) addresses this in its template for company-specific data analysis skills. Under Entity Disambiguation, the generated skill is told: "When users mention these terms, clarify which entity they mean". The example takes the word "User":

```markdown
**"User" can mean:**
- **Account**: An individual login/profile ([PRIMARY_TABLE]: [ID_FIELD])
- **Organization**: A billing entity that can have multiple accounts ([ORG_TABLE]: [ORG_ID])
```

Each meaning is tied to a table and an ID field, so once the product manager says which one she wants, the skill shows where to count. The template marks this as an example format to be customized based on discovery, so a company's own ambiguous terms belong there.